**I only want `web_fetch` to read our help center. If I add that host to the environment, does anything else gain access?**

Yes, the sandbox does. In a Claude Managed Agents (beta) environment with `limited` networking, a host added to `allowed_hosts` for a web tool is equally open to code running in the sandbox, so list only hosts you operate or trust.

You do need the entry, though. When `allowed_hosts` is empty, `web_fetch` returns no pages and `web_search` returns no results. A web tool with no list of its own returns content only from the hosts in `allowed_hosts`, but you should set `allowed_domains` on the tool as well.